**DELETE on `installation_settings/organization` gives 404. Plugin exists. Why?**

For an organization-owned plugin, check whether there is anything to remove. The Claude Enterprise Plugins API returns `404` from `DELETE /v1/organizations/plugins/{plugin_id}/installation_settings/{target}` when the target holds no installation setting of its own. A plugin that already inherits its marketplace's default has no organization-wide setting, so deleting the `organization` target gives `404`. A group that has no setting on the plugin produces the same status.

You can confirm this with `GET /v1/organizations/plugins/{plugin_id}/installation_settings`: the organization-wide entry is absent while the plugin inherits the default. Check ownership too, since the installation-setting endpoints return `404` for member-owned plugins, which have shares instead.